At a manufacturer, a developer maintains factory software scattered across folders whose names explain little. He wants Claude Code to know where things live before it starts opening files.

Anthropic recommends a codebase map when code isn't consolidated in a conventional directory structure. As its May 14, 2026 article on large codebases describes it, the map is a lightweight markdown file at the repo root that lists each top-level folder with a one-line description of its contents. Claude can scan it like a table of contents.

Scale changes the approach. With hundreds of top-level folders, the root file should cover only the highest-level structure, and CLAUDE.md context files in subdirectories supply the next level of detail, loading on demand as Claude moves through the tree. In simpler cases, @-mentioning the specific files or directories can do the same job.